The owner of a small consulting firm likes the idea of automating sales chores but has two worries. A message might go out that nobody reviewed, and the company's numbers might end up living somewhere other than its usual systems.

Anthropic's on-demand webinar "How Anthropic's sales team run their week with Cowork" takes up how to stay in control of Claude Cowork sales workflows. It presents plain-language prompts and human approval on every send, so a person signs off before anything is sent. Salesforce and the data warehouse remain the system of record, meaning the authoritative home of the data. Travis Bryant and Brittney Tong of Anthropic's sales team present this together with the workflows they use each week.